A team splitting traffic between the Claude API and Claude Models on Google Cloud (Anthropic managed) gets identical model coverage for injecting system instructions mid-session, whether through the Messages API or Managed Agents. Coverage spans Claude Haiku 5.5; Claude Sonnet 5.6 and 5.5; Claude Opus 5.6, 5.5, 5 and 4.8; Claude Mythos 5.2, 5.1 and 5; and Claude Fable 5.2, 5.1 and 5, for 13 in total. The feature is mid-conversation system messages, sent as a `role: "system"` message or a `system.message` event depending on the product.